A white-label email-assistant vendor bills its business clients by the day and pauses billing for any client that Anthropic has restricted. Today an employee pauses and resumes accounts by hand, often late. Each client is represented by a user profile, the Claude Platform feature that identifies the end customer behind an API request.

Organization webhooks fit both halves of this workflow. They were added to the Admin API in beta on October 20, 2026. The `/v1/organizations/webhooks` endpoints register webhook endpoints for two event types:

1. Anthropic restricts or bans one of the organization's user profiles.
2. That restriction or ban ends.

The vendor's billing service can pause on the first event and resume on the second. Two prerequisites applied: requesting access from the Anthropic account team, and sending the `webhooks-2026-10-07` beta header on calls to these endpoints.